# Worked example: reading `spend_summary` after a denial

An administrator denies a spend limit increase request through the Claude API's Deny Spend Limit Increase Request endpoint and wants to know how much room the member has left. The response is a `SpendLimitIncreaseRequest` object. Its `status` is always `"approved"`, `"denied"` or `"pending"`, and its `period` is `"daily"`, `"weekly"` or `"monthly"`. The figures sit in `spend_summary`, excerpted here:

```json
"spend_summary": {
  "amount": "50000",
  "currency": "USD",
  "period": "daily",
  "period_to_date_spend": "12050.5"
}
```

This field is a `SpendSummary` (or `null`), the per-member effective-limit report row from `GET /spend_limits/effective`. Besides the four fields shown, it carries `actor`, `auto_raise`, `scope`, `source` and `spend_limit_id`.

**Unit.** `currency` is the ISO 4217 code of the organization's billing currency, and both money fields use its minor unit. For `USD` that unit is the cent.

**Window.** The row's `period` says which period the limit and the spend are reported for, here a day.

**Limit.** `amount` is the effective limit, written as a non-negative integer decimal string. `"50000"` cents is $500.00.

**Spend.** `period_to_date_spend` is what the member has spent so far in the current period. `"12050.5"` cents is $120.505. The half cent appears because metered usage is not rounded to whole cents, and up to three decimal places may occur.

**Headroom.** 50000 − 12050.5 = 37949.5 cents, or $379.495.

Two values would break this arithmetic. With a `null` amount, no limit applies for this period, though another period may still cap the member because periods resolve independently. With a spend of `"0"`, the reading may be temporarily unavailable.